**Worked example: 2025 revenue against the economy in Claude Cowork**

A finance team has four PowerPoint board decks, one per quarter of 2025, and asks Claude Cowork to compare revenue growth with GDP growth and inflation. The figures below are example numbers.

**Revenue.** Claude reads the decks as they are, with no cleanup beforehand, and extracts the quarterly revenue and year-over-year (YoY) growth:

| Quarter | Revenue | YoY |
|---|---|---|
| Q1 2025 | $12.4M | +18% |
| Q2 2025 | $14.2M | +22% |
| Q3 2025 | $15.8M | +19% |
| Q4 2025 | $17.1M | +16% |

The full year comes to $59.5M, with growth averaging 19%.

**Economic indicators.** Through the Claude in Chrome connector, Claude opens FRED, a site that publishes economic data, in a new browser tab and takes the values from it. GDP growth runs 2.1%, 2.4%, 2.2% and 1.9%, averaging 2.2%. Inflation (CPI) declines from 3.2% to 3.0%, 2.8% and 2.6%.

**Finding.** Average growth of 19% against GDP growth of 2.2% means the company is growing roughly 9x faster than the broader economy.

**Files.** Claude produces two. `Revenue-vs-Economy-Chart.png` is the comparison chart, ready to go into a deck. `Economic-Context-Summary.md` is a Markdown summary with talking points for the board discussion.

**Verification.** One step remains for the team before the chart is used. Someone opens one of the original decks, say the Q2 deck, and confirms that the slide shows the $14.2M that Claude extracted. They also check that the FRED values belong to the quarters that were requested, Q1 through Q4 2025.